**Can a user turn follow my tool-removal system message?**

*My Python chat loop on Claude Sonnet 5.6 appends the removal first, then the user's new text.*

Flip that order. Under the Claude API's mid-conversation tool changes (beta), a system message carrying a `tool_removal` block has two valid positions: immediately ahead of an assistant message, or at the very end of `messages`. A user message directly after it satisfies neither. Append the user's text, then the removal:

```python
messages.append({"role": "user", "content": "Plan my afternoon."})
messages.append({"role": "system", "content": [
    {"type": "tool_removal", "tool": {"type": "tool_reference", "name": "get_weather"}},
]})
```

The removal is now the final entry, and once you append Claude's reply it sits immediately before an assistant message. Use the beta header `inline-tools-2026-09-15` or `mid-conversation-tool-changes-2026-07-01`, the latter being the only one on Bedrock Mantle and Vertex.